**Q: How much code am I on the hook for? My Claude support bot has never had an eval script, and I'm about to try `/claude-api build-eval`.**

The app-specific part is three functions. In a project with no runner to adapt, the Claude API skill's `/claude-api build-eval` workflow copies `shared/evals/report/runner-scaffold.mjs` into your repo as the starting point. The functions to fill in are `loadCases`, `runCase` and `gradeCase`, which match the three parts of an eval: a set of input examples, a way to run your app against each input, and a way to grade each output. Plumbing such as resume, backoff and the per-case time ceiling is already in the scaffold. This path applies only when no runner exists; a project that has one keeps it.